A handshake error like `wrong curve` during a P-384 test calls for one of two changes to a Claude API client: turning on TLS 1.3 (the preferred option) or turning on `secp384r1`, the P-384 curve. The test itself is a request to a site that already uses P-384, sent through the client, proxy, and TLS configuration that carry Claude traffic. The address to request is `https://code.claude.com/docs`.